**Q: Endpoint and body fields for trading a Linked billing code for tokens? Python preferred.**

POST JSON to `https://auth.claude.com/v1/oauth/token`. No SDK covers `auth.claude.com`, so for Claude Platform's Linked billing (beta) you make the call over HTTP, for example with `httpx2`, which comes with the Anthropic SDK. Validate the callback before posting: compare `state` using `secrets.compare_digest`, then check `iss`, then look for `error`. In this code, `params` holds the callback's parameters and `code_verifier` is the PKCE secret you stored when the approval began.

```python
import os
from pathlib import Path

import httpx2

assertion_file = Path(os.environ["CLIENT_ASSERTION_FILE"])

response = httpx2.post(
    "https://auth.claude.com/v1/oauth/token",
    json={
        "grant_type": "authorization_code",
        "code": params["code"],
        "code_verifier": code_verifier,
        "redirect_uri": "https://app.example.com/claude/billing/callback",
        "client_id": "clid_01ABcDeFgHiJkLmNoPqRsTuV",
        "client_assertion_type": "urn:ietf:params:oauth:client-assertion-type:jwt-bearer",
        "client_assertion": assertion_file.read_text().strip(),
    },
    timeout=10,
)
```